# Handover note: the warehouse stock bot on Claude Haiku 5.5

Priya, you take over the bot on Monday. It answers stock questions through the Messages API with one lookup tool, and every request turns off thinking with this Python argument:

```python
thinking={"type": "disabled"}
```

Claude Haiku 5.5 accepts that value at `high` effort or lower. Here is what to keep in mind.

**Watch the tool calls.** With no thinking, Claude Haiku 5.5 can skip a lookup that the question needs, or type out the tool call as plain text. If a reply looks like either, go to the Turn off thinking troubleshooting page, which also covers errors about `"disabled"` and `"between_tools"`.

**Leave the setting alone during a lookup.** If you add a mode that turns thinking back on, apply it between turns and not in the middle of a tool loop. Expect cached messages to miss whenever `thinking.type` changes.

**Don't add thinking block clearing.** Someone suggested it for long chats. A request that uses it while thinking is off returns a 400 error.

**The Managed Agents idea needs a different control.** Turning off thinking exists only on the Messages API, for select models. In Managed Agents thinking is always on, so a port would lower effort on the agent's model.

**Replace the argument above before moving to a model that always thinks.** Claude Sonnet 5.6 is one such model, and thinking-off code fails on it. Start at `low` effort. It works on models that always think and on models such as Claude Haiku 5.5 that allow thinking off, so you can test it before the move.